`<config_dir>/active_config` supplies the active Anthropic profile name whenever `ANTHROPIC_PROFILE` is unset. A profile is a named configuration file for the Claude SDK and the `ant` CLI, and `<config_dir>` is the directory that holds profiles. The command `ant auth login` writes `active_config` in two cases: when it names a profile, or when the file doesn't exist yet. If neither the variable nor the file gives a name, the literal name `default` is used.